The trigger and `clear_at_least` are the two settings that make Claude API context editing (server-side clearing of old tool uses or thinking) friendlier to the prompt cache. A high trigger keeps clears infrequent, so they happen in a few large batches instead of every turn. `clear_at_least` states the minimum a clear must remove. When a clear would remove less than that, it is skipped, since it would not be worth the cache write.